Controlling an engagement and releasing a service are two separate categories of common methods in the Android Reference Map for the Zoom Contact Center Android SDK, a file in the contact-center skill of the partner-built Zoom plugin for Claude (anthropics/knowledge-work-plugins). Engagement control has two methods, one named for chat and one for video:

```
endChat()
endVideo()
```

The release category holds one method:

```
releaseZoomCCService(key)
```